**How do I stop my Zoom Phone integration from breaking when payloads or endpoints change?**

The phone skill of the partner-built Zoom plugin, in Anthropic's knowledge-work-plugins repository, handles this under a version drift strategy made up of four practices. Inbound payloads are normalized in one adapter layer. Endpoint constants are kept centralized by version target. Optional payload fields go behind feature flags. Finally, event handlers stay tolerant of added fields and of enum expansion, meaning new values in an enumerated field. That last practice applies to both kinds of handler, the webhook ones and the Smart Embed ones.